**`--bare` in CI and scripts**

The `--bare` flag makes a `claude -p` command, Claude Code's non-interactive mode, start without loading your hooks, auto memory, or `CLAUDE.md`. It is meant to be added in CI and other scripted environments. Bare mode also skips auto-discovery of skills, custom commands, subagents, and MCP servers, which reduces startup time. Claude Code still reads settings files and their permission rules in this mode.

```bash
claude --bare -p "Summarize this project"
```